**Web fetch and protected health information**

Web fetch, a Claude API tool, has split ratings in Anthropic's feature eligibility tables: "Yes" for zero data retention (ZDR) and "No" for HIPAA. The HIPAA Implementation Guide, found at trust.anthropic.com/resources, also marks it as not covered. Protected health information (PHI) must stay out of it. A ZDR arrangement doesn't block the tool, so a request that uses it can succeed without being covered by a Business Associate Agreement (BAA).